To get a school-cafeteria menu assistant deploying from CI, a volunteer pasted an API key into the pipeline's secrets. The key came from a different workspace than the one holding the agents, and the run was refused.

`ant apply`, the `ant` CLI command (version 1.30.0 or later) that creates and updates Claude API resources from files, checks where its credentials lead. The lockfile, `claude-lock.json`, records the organization and workspace that the resources live in, and credentials resolving to any other organization or workspace are refused.

Swapping in another key isn't the recommended fix. In CI, `ant apply` should authenticate with Workload Identity Federation rather than a stored API key: the job presents an identity token, such as a GitHub OIDC token, which is exchanged under a federation rule. The identity it uses must reach the same organization and workspace that the lockfile names.